**Q: I'm building a report of which product features each role can use, based on the Anthropic Terraform provider's role permissions data. Can I just look for a row per feature?**

Matching only per-feature rows can miss access. The `anthropic_beta_rbac_role_permissions` data source (provider `anthropics/anthropic`, public beta) can return a blanket row, which is an `organization` grant whose `action` is `capability_access_all` or `capability_access_all_ga`. Its documentation warns that a consumer enumerating a role's per-feature grants "should treat a blanket row as granting every product-feature entitlement it covers, or it will under-report the role's effective access."

Your report therefore needs to expand those rows. `capability_access_all` covers every product-feature entitlement except `inference_hooks_inspection`, and `capability_access_all_ga` covers the subset of those for stable features as it stands at permission-check time. Neither mode grants model-access entitlements.